**Choosing an agent's parts instead of flipping switches**

If you want to select an agent's tool categories and sub-agents yourself and write its system prompt by hand, the part of Anthropic's agent-sdk-workshop repository that works this way is the breakouts. Setting up an agent by toggling three boolean values belongs to the other part of the workshop, the guided demo. The company-briefing agent exists in both styles, because the `00-warmup` breakout reassembles the demo's agent from picked parts.